Priya maintains the support dashboard for a language-tutoring app built on the Claude API. She wants to show staff whether Anthropic has limited a learner, and she worries that her code will break if a new label appears one day.

A user profile in the Claude API is the record a platform registers for one of its end customers. Anthropic's enforcement status of that profile has the type `UserProfileEnforcementStatus`, with four values: `unrestricted`, `pending`, `restricted` and `banned`. Anthropic may add more, so the list is open, and any value the caller does not recognize should be read as `restricted`. Priya can apply that rule in one place:

```python
KNOWN = {"unrestricted", "pending", "restricted", "banned"}

def read_status(value):
    return value if value in KNOWN else "restricted"
```

An unfamiliar value then appears on her dashboard as `restricted`, never as `unrestricted`.